**Q: Aren't agents and workflows the same thing? I was going to skip that part of the Claude Academy Vertex AI course.**

The course treats them as separate topics and has a lesson titled "Workflows vs agents". It belongs to the "Agents and workflows" module of "Claude with Google Cloud's Vertex AI" on Claude Academy. Three lessons in that module cover kinds of workflow: parallelization workflows, chaining workflows and routing workflows. Two more follow, one on agents and tools and one on environment inspection, before the lesson comparing workflows and agents. This is the last of the eight topic modules, and its quiz is followed by the final assessment.